**Q: We want our PHP backend talking to Claude on API version `2026-10-21`. What do I actually change?**

Change the version of the SDK that you have installed. Upgrade the Anthropic PHP SDK (the Composer package `anthropic-ai/sdk`) to version 1.0.0, which is the first version whose requests use Claude API version `2026-10-21`.

The upgrade is the step because this SDK ties the API version to its own major version. Your requests use the API version that was current when your major version was released, so releases before 1.0.0 do not send `2026-10-21`. Anthropic's guide "Migrating to API version 2026-10-21" explains how to carry out the upgrade.